**"Iterations" in the claude-code-playground entry template**

"Iterations" is the last of four items under "How it was built" in `_template/README.md`, the README template for entries in the anthropics/claude-code-playground repository maintained by the Anthropic DevRel team. It asks authors to record what they tried, what did not work, and what they changed. The template singles this item out with the words: "This is the most useful part; do not skip it."